# Decision guide: who should be able to invoke a custom skill?

By default, a Claude Code skill can be invoked by the user with `/skill-name` or by Claude when it is relevant. Two frontmatter settings in `SKILL.md` narrow that choice. The sample skills in the skills reference of the claude-code-setup plugin (anthropics/claude-plugins-official) show each setting in use.

## Is the skill background knowledge?

Set `user-invocable: false`, which leaves Claude as the only invoker. The sample `project-conventions` skill works this way, as knowledge that Claude applies automatically when writing or reviewing code:

```yaml
---
name: project-conventions
description: Code style and patterns for this project. Apply when writing or reviewing code.
user-invocable: false
---
```

Its body has three parts: naming conventions, patterns and forbidden practices.

## Should only the user start it?

Set `disable-model-invocation: true`, which the reference recommends for skills with side effects. Three of the samples that carry this setting are:

- **`new-component`** scaffolds a React component, its tests and a Storybook story. It works from `component.tsx.template`, `component.test.tsx.template` and `component.stories.tsx.template` in a `templates/` folder, replacing `{{ComponentName}}` with the PascalCase name and `{{component-name}}` with the kebab-case name.
- **`gen-test`** receives its target through the `$ARGUMENTS` placeholder. Its instructions have Claude analyze the source file, identify the functions or methods to test, generate tests that match project conventions, and place them in the appropriate test directory.
- **`release-notes`** works from git history. Claude is told to group commits by type (feat, fix, docs, etc.), write user-friendly descriptions, highlight breaking changes, and format the notes as markdown.

## Does neither question apply?

Leave both settings out. The default, open to both the user and Claude, is meant for general-purpose skills.